Outcomes is a feature of Claude Managed Agents in which the developer writes a rubric describing what success looks like, and the agent works toward it. A separate grader evaluates the agent's output against the rubric's criteria. The grader runs in its own context window, so the agent's reasoning does not influence it. When something isn't right, the grader pinpoints what needs to change, and the agent takes another pass.